**We're a biotech, and I'm told Claude Science is the one for scientists. So we only need that, right?**

Probably not. Anthropic's Claude Science product guide does describe Claude Science as the surface built for scientists, so the first half of what you heard holds up. But the guide also says that other Claude products cover the document, software and enterprise work that surrounds scientific discovery, and that most life sciences organizations deploy more than one Claude surface. A "surface" here means one of the products through which a team uses Claude. Besides Claude Science, the guide covers Claude Chat, Claude Cowork, Claude Code, Claude for Microsoft 365, Claude Platform and Claude Managed Agents.